**Worked example: two concurrent threads in a Claude Managed Agents session**

Suppose an agent in a Claude Managed Agents session spawns two session threads, and a developer wants to know which duration determines the runtime cost.

**Permission to spawn.** In the beta Sessions API, `BetaManagedAgentsSessionMultiagentSubagents` states whether spawning is possible. This session has `BetaManagedAgentsSessionMultiagentSubagentsEnabled`, with `type: "enabled"`. Had it been `BetaManagedAgentsMultiagentSubagentsDisabled`, with `type: "disabled"`, the agent could not spawn session threads.

**Available agents.** The enabled object's `predefined_agents` array holds `BetaManagedAgentsSessionThreadAgent` entries, which are full definitions of the saved agents that the agent can spawn. Its `inline_agents` field says whether the agent may also define unsaved, inline agents when it spawns threads.

**Finding the threads.** The first call below lists the session's threads, and the second gets one of them. The third archives a thread.

```
GET  /v1/sessions/{session_id}/threads
GET  /v1/sessions/{session_id}/threads/{thread_id}
POST /v1/sessions/{session_id}/threads/{thread_id}/archive
```

**Counting the time.** For illustration, thread A is in running status from second 0 to second 60, and thread B from second 20 to second 80. To keep the arithmetic simple, no other thread's activity is counted.

- `active_seconds` in the usage object, `BetaManagedAgentsSessionUsage`, covers time when at least one thread was running. The 40 overlapping seconds count once, so the value is 80.
- `stats.active_seconds` sums each thread's own active time, so the value is 60 + 60 = 120.

The session's runtime cost is priced on the usage object's `active_seconds`, which is 80 seconds in this example.